Deciding a sandbox policy session by session is what one demo in anthropics/claude-quickstarts adds to the NVIDIA OpenShell example. It reuses the work handler `openshell/on-work.sh` and points the variable `ON_WORK_HOOK` at `openshell-policy/dispatcher/hook.sh`, which makes the policy decision for each session. Anyone setting it up should get the base `openshell/` demo running beforehand and pass that demo's checks for OpenShell, Docker and the gateway. The extension lives in `managed-agents/self-hosted-sandboxes/openshell-policy/`, and its own `start.sh` launches it.